# Where does the message go? Claude Code hook events that exit code 2 can't block

Many Claude Code hook events can't be blocked by exit code 2, the code that means "stop, don't do this." What remains is the question of who sees the hook's stderr.

**Claude sees it.** `PostToolUse` and `PostToolUseFailure` fire once the tool has run or failed, so exit 2 passes stderr to Claude and undoes nothing. To halt things after tools run, use `PostToolBatch`, where exit 2 stops the agentic loop before the next model call.

**Only the user sees it.** This group is `SessionStart`, `SessionEnd`, `SubagentStart`, `CwdChanged`, `FileChanged`, `PostCompact`, and `PostModelSwitch`. With `SessionStart`, `SubagentStart`, or `PostModelSwitch`, the session or subagent proceeds, and a synchronous hook's stderr shows under a `<hook name> hook failed` notice in the terminal transcript. For `SubagentStart`, the notice is in the subagent's transcript.

**The debug log gets it.** `DirectoryAdded` sends stderr there, as the directory is already added.

**Claude Code ignores it.**

* `StopFailure` and `Interrupt`: output and exit code are ignored, apart from `terminalSequence`.
* `Notification` and `Setup`: exit code and stderr are ignored.
* `PermissionDenied`: exit code and stderr are ignored because the denial already happened. JSON with `hookSpecificOutput.retry: true` tells the model it may retry, except for no-verdict denials, where Claude Code ignores `retry: true`.

Two further events stand alone. Claude Code ignores the exit code of an `InstructionsLoaded` hook, and exit 2 from a `MessageDisplay` hook leaves the original text displayed.